Three routes lead to a scheduled agent in Claude Managed Agents, all of them part of setup. File-based projects add `deployments/<name>.md` to `ant apply`, referring to the agent and environment by path (an `env_...` ID for a reused environment). SDK projects wait for both IDs, then pass `schedule`, `initial_events` and `async_tools` to `deployments.create()`. Deployments are newer than the other resources, so check availability:

```sh
ant beta:deployments --help
```

```python
hasattr(client.beta, "deployments")
```

Where they are missing, send the `managed-agents-2026-04-01` beta header with a raw `POST /v1/deployments`.